Token endpoints of authorization servers are where a self-hosted Claude Managed Agents server trades workload authorization grants (beta; signed JWTs identifying an agent) for OAuth access tokens. Their host and port go in `mcp.allowed_hostnames`, but the endpoints themselves stay out of `agent_identity.direct.audiences`. Were one listed there, an MCP server could offer an agent token at that endpoint as if it were a grant.